**Acting on a prompt before Claude sees it**

Claude Code offers two points for running a hook, a user-defined handler, ahead of Claude reading input. If you want to stop a user-typed command from turning into a prompt, the event to use is `UserPromptExpansion`, which runs before the expanded text gets to Claude and is able to block it. To react whenever a prompt is submitted and not yet processed, register under `UserPromptSubmit`. Expect that second event on turns Claude Code begins by itself too, not only on ones a person typed.